**Glossary of the Anthropic SDK's OpenTelemetry options**

The Anthropic SDK can emit an OpenTelemetry span for each request that it sends. Six options decide what goes into those spans and where they end up. The entries use the Python spellings. Any option can be set in code where the language's SDK offers it, and four also accept an environment variable.

**`traces.content_mode`**: Chooses whether prompts and responses appear in spans. The default is `metadata_only`, and the value `content` adds them, as in `ANTHROPIC_OPEN_TELEMETRY_TRACES_CONTENT_MODE=content`.

**`traces.max_content_bytes`**: Changes the content limit that applies to each span, which starts at 0.75 MB. Its variable is `ANTHROPIC_OPEN_TELEMETRY_TRACES_MAX_CONTENT_BYTES`.

**`conversation_id`**: Ties several calls together as one conversation by writing an ID to `gen_ai.conversation.id`. It has no default value and no listed environment variable. The ID leaves the application in both content modes, so it must never hold personal data or secrets.

**`tracer_provider`**: Picks the tracer provider, the object that creates spans and passes them to an exporter. The registered provider is the default, and no environment variable is listed.

**`propagation`**: Controls the trace context and baggage headers that accompany requests. It is on by default. `ANTHROPIC_OPEN_TELEMETRY_PROPAGATION=false` stops the headers, which suits an application whose HTTP client instrumentation sends them already. Spans keep coming with propagation off. C# is the only SDK without this option.

**`open_telemetry`**: Switches spans off for one client. Spans are on by default, and the variable form is `ANTHROPIC_OPEN_TELEMETRY=false`.